**Q: The MCP examples I've seen just print progress to a terminal, but I'm building a web app. Is printing the only option?**

Printing is only the approach for command-line tools. How a Model Context Protocol (MCP) client presents logging and progress notifications depends on the type of application. A CLI application simply prints messages and progress to the terminal. A web application like yours pushes the updates to the browser using WebSockets, server-sent events or polling. A desktop application updates progress bars and status displays in its UI.

In all three cases the MCP server emits the notifications and the client's callback functions receive them, so the presentation logic lives in those callbacks on the client side.